To have call briefs or a weekly pipeline summary waiting before the workday begins, a salesperson with connected tools can put that routine work on a schedule in Claude or save it as a skill (stored instructions for a single task). One caution applies to the scheduled option: newly created scheduled tasks may be set to act without asking for approval, so their mode should be checked right after creation.